**Q: So if a brand has thousands of products, Netomi has to reason through the catalog again for each visitor, right?**

No. Netomi's primed reasoning is meant to avoid that repetition by working through much of a brand's complexity in advance. Founder and CEO Puneet Mehta illustrated it with a brand Netomi works with that has about 4,000 products. For that brand, he said, the reasoning happens once, and then it happens again when a new product comes in. The conclusions are kept in Netomi's digital world model, a structured graph of the brand's products, content, policies, and actions, where they are available as customers browse.